**Q: My Claude Code plugin has a hooks configuration file, and I've been bitten by malformed JSON before. Is there a way to check it before I start a session?**

A: Use `validate-hook-schema.sh`, a utility script that ships with the hook-development skill in Anthropic's plugin-dev toolkit (claude-plugins-official repository). It validates the structure and syntax of a plugin's `hooks.json`, the file that declares which hooks run on which Claude Code events. Pass it the path to that file:

```bash
scripts/validate-hook-schema.sh hooks/hooks.json
```

The check is worth running first, because the skill notes that Claude Code validates hooks at startup and that invalid JSON in `hooks.json` causes a loading failure.